`speed` and `inference_geo` are Claude API request parameters that act as price modifiers: they can be billed at a premium over the standard rate. Token counts alone do not show that premium. A cost profile should search the request-building code for these two parameters and for any other parameter billed above the standard rate, and take the rates from Anthropic's Pricing page.